# Decision guide: can the Claude API delete this RBAC Group?

The Claude API removes an RBAC (role-based access control) Group through its Delete RBAC Group endpoint, `DELETE /v1/organizations/rbac_groups/{rbac_group_id}`. Two questions are worth answering before the call, and a third matters once the response arrives.

**Is the organization a Claude Enterprise organization?**

- No: the endpoint is not an option. The entire RBAC Groups API, including deletion, is limited to Claude Enterprise organizations.
- Yes: go on to the group's origin.

**Did an identity provider provision the group?** Groups created that way have the source type `"scim"`.

- The source type is `"scim"` and a directory is connected: the API cannot delete the group.
- The source type is `"scim"` and no directory is connected: this restriction does not apply, because it holds only while a directory is connected.
- The group has another source type: this restriction does not cover it.

**What came back?** Passing both checks makes the request worth sending, but it can still be refused. The endpoint can answer with HTTP 400 and put either `rbac_group_grants_owner_access` or `rbac_group_owner_access_unconfirmed` in the `error.details.error_code` field of the response body.

Consider an administrator at a Claude Enterprise organization who is cleaning up two groups while a directory is connected. The first group has the source type `"scim"`, so it stays out of the API cleanup. The second was not provisioned by an identity provider, so the administrator places its ID in the path, sends the `DELETE` request, and reads `error.details.error_code` if the status is 400.